`tool_choice` in a Claude API request holds the setting that limits how many computer use actions Claude sends at once. With `disable_parallel_tool_use` set to `true` inside it, Claude returns at most one member `tool_use` block per turn from the `computer_toolset_20260801` toolset. A member is an individual action such as `screenshot` or `type`, and Claude often sends several of them in one turn otherwise. The setting is meant for agent loops that can run only one action for each round trip.